The Unity Video SDK skill in the partner-built Zoom plugin for Claude carries a warning about versions: "Unity wrapper version may lag native SDK versions." The wrapper is the form in which the Zoom Video SDK is integrated into Unity projects. Alongside that note, the skill advises, "Validate feature availability before promising parity with native platforms." The skill is stored in Anthropic's knowledge-work-plugins repository on GitHub.